`prefix_mismatch_behavior` has a value, `"drop_block"`, that comes with a precondition on the Claude API: it needs `adaptive` thinking. The field governs what happens when the preserved-thinking prefix check finds that the conversation before a replayed thinking block has changed. A harness whose models each have their own `system` or `tools`, and that does not use `adaptive` thinking, takes another route: one shared `system` and `tools`, with all earlier thinking deleted once.